**Q: I thought Business Pulse wrote every date in ISO format and every percentage to one decimal place. Am I remembering the formatting rules properly?**

Not quite: both rules depend on context. The business-pulse formatting rules in Anthropic's Small Business plugin use one decimal only for trend percentages, as in "▲ 8.3%", and integers elsewhere. Dates in prose are human-readable and follow the owner's country convention, which is "14 Apr" for most countries and "Apr 14" for the US. ISO dates such as "2026-04-14" are for metadata. The rules also limit length: the report should aim for one page, with two pages as the maximum, and prose should be tightened wherever a part balloons.